**Q: What happens at the end when I run `/campaign-plan`? Do I get the plan and that's it?**

You get the plan and then an offer of next steps. The campaign-plan skill in Anthropic's marketing plugin, designed primarily for Cowork and also usable in Claude Code, tells Claude to present the full campaign brief with clear headings and formatting. After the brief, Claude is instructed to ask:

"Would you like me to:
- Dive deeper into any section?
- Draft specific content pieces from the calendar?
- Create a competitive analysis to inform the messaging?
- Adjust the plan for a different budget or timeline?"

The calendar in the second option is the content calendar included in the brief.